**Q: How do I point the computer-use-best-practices demo at Google Cloud or AWS? I've already installed `requirements.txt`.**

Set `cfg.provider`, which selects the API surface in this anthropics/claude-quickstarts demo. It accepts `"anthropic"` (the default, first-party API), `"vertex"` (Google Cloud, via `AnthropicVertex`) or `"bedrock"` (AWS, via `AnthropicBedrock`). Installing `requirements.txt` isn't enough for the two cloud providers, because they need optional SDK dependencies that the file leaves out. Install the one that matches your provider:

```bash
pip install "anthropic[vertex]"
pip install "anthropic[bedrock]"
```

The `.env.example` file shows the credentials that each provider expects. The advisor tool and server-side autocompaction are first-party-only beta features, so both must be set to `False` on Vertex or Bedrock, or the demo raises a `ValueError` at startup.